**Custom model IDs and typos in model names**

A gateway model ID or custom model ID may be unknown to Claude Code, which then assumes a context window size and tells you the number: `Claude Code doesn't recognize the model "<model>", so it assumes a context window of <N> tokens`. A typo is handled with a suggested name: `Claude Code doesn't recognize the model "<model>". Did you mean "<suggestion>"?`. The first case calls for correcting the window, and the second for fixing the name.